**Q: My Zoom chatbot runs on my laptop while I build it. How do I get Zoom's webhooks to arrive there?**

Use a tunneling tool. For local testing, the Team Chat / Chatbot deployment guide in the partner-built Zoom plugin (published in Anthropic's knowledge-work-plugins GitHub repository) says to expose your local development host over HTTPS with such a tool so that you can test webhooks. The tunnel addresses the guide's basic requirement that Zoom must be able to reach the webhook endpoint over public HTTPS. Tunneling appears in the guide as local-testing advice, while its production recommendation is to run behind a reverse proxy that handles TLS termination.